The Monitor tool in Claude Code lets Claude wait on a build or a deploy and respond when something happens. It does so by running a command in the background and sending each output line to Claude. Anthropic's changelog contrasts this with the alternative, in which Claude sleeps for a while and then checks back on the job.